# How to create a memory through Google Cloud (Anthropic managed)

In the Claude API, a memory is a text document kept at a path inside a memory store. The Create a Memory endpoint adds one, and its requests carry the beta header `agent-memory-2026-07-22`. These steps send that request with curl through Google Cloud (Anthropic managed).

1. Set three shell variables. `ANTHROPIC_GOOGLE_CLOUD_PROJECT` holds the Google Cloud project, `ANTHROPIC_GOOGLE_CLOUD_WORKSPACE_ID` holds the workspace ID, and `MEMORY_STORE_ID` holds the store's `memstore_...` ID. All three are substituted into the URL.
2. Have the gcloud CLI available. The bearer token is a Google access token printed by `gcloud auth application-default print-access-token`, which takes the place that `$ANTHROPIC_API_KEY` has in a direct Claude API call.
3. Write the JSON body. It has two fields, exactly as on the direct Claude API: `content` is the memory's UTF-8 text, up to 100 kB (102,400 bytes), and `path` says where the memory lives and must begin with `/`.
4. Send the request.

```bash
curl https://claude.googleapis.com/v1/projects/$ANTHROPIC_GOOGLE_CLOUD_PROJECT/locations/global/workspaces/$ANTHROPIC_GOOGLE_CLOUD_WORKSPACE_ID/invoke/v1/memory_stores/$MEMORY_STORE_ID/memories \
    -H 'Content-Type: application/json' \
    -H 'anthropic-version: 2026-10-21' \
    -H 'anthropic-beta: agent-memory-2026-07-22' \
    -H "Authorization: Bearer $(gcloud auth application-default print-access-token)" \
    -d '{
          "content": "content",
          "path": "/P"
        }'
```

Keep the `Authorization` header in double quotes, so that the shell runs the gcloud command and inserts its output. Replace `"content"` and `"/P"` with real values, such as a note saved at `/projects/foo/notes.md`, and remember that paths are case-sensitive.

A successful call returns a `memory` object with a `mem_...` ID. Create operations default to the `basic` view, so `content` in the response is `null` unless the query parameter `view=full` is added.